**Computer use: block order when a turn has text and a screenshot**

The computer use tool on the Claude API benefits from a fixed order in any user turn that holds both an instruction and a screenshot. Build the `content` array with the instruction's text block first and the screenshot's `image` block after it. Supported models such as Claude Opus 5.5 click more accurately when the description of the target is provided before the image is processed. A turn asking Claude to press a Submit button would thus list that request ahead of the captured screen.